A hobbyist has changed the code of his living-room media player, but the device refuses to run his build without a key he lacks. He wants to know what the software's license calls the missing material. The software is under the GNU General Public License v3.0, whose text appears for FFmpeg 7.0.2 in THIRD_PARTY_NOTICES.md of the anthropics/skills repository.

The term is "Installation Information". For a User Product (a consumer product, or anything designed or sold for incorporation into a dwelling), it means any methods, procedures, authorization keys, or other information required to install and execute modified versions of a covered work in that product from a modified version of its Corresponding Source, the code needed to build, install, run and modify it. The information must suffice to ensure that the modified object code's continued functioning is in no case prevented or interfered with solely because modification has been made.